**Q: I don't want one long undifferentiated list of mismatches from a headcount recon in Claude Cowork. How do I get them sorted by type?**

List the categories you want in the prompt, and the reconciliation comes back already tagged. Four categories cover the answers your business partners need:

- **Hired-not-planned:** unplanned hires.
- **Open reqs:** budgeted heads still open.
- **Ghost roster:** roster entries with no payroll.
- **Miscoded contractors:** contractors coded as FTE (full-time equivalent).

Claude Academy's sample prompt includes them in parentheses: "list every difference (unplanned hires, budgeted heads still open, roster entries with no payroll, contractors miscoded as FTE)." Put that clause after you've named the roster, the plan and general ledger payroll as the sources to compare.